**Bills, card transactions and expenses compared in the Light connector for Claude**

The Light connector, listed in the Claude marketplace, lets Claude work with a user's data in the Light finance platform. Three kinds of spending records appear in the listing, and each comes with its own pairing of what can be found and what can be done.

| Record type | What a user can ask Claude to do | Listed tools with matching names |
|---|---|---|
| Bills and vendors | Search bills and vendors; manage payables | `search_bills`, `get_bill_details` |
| Cards and card transactions | Look them up; edit draft transactions | `get_card_details`, `get_card_transaction_details`, `modify_draft_card_transactions`, `attach_card_transaction_receipt` |
| Expenses | Draft them; submit them for reimbursement | `get_draft_expenses`, `get_reimbursement_profile`, `get_reimbursement_status` |

The word "draft" plays a different part in the last two rows. For cards it limits what is edited, since the listing speaks of editing draft transactions. For expenses it names an action, because a user can ask Claude to draft an expense and then submit it so that the spending is reimbursed. The bills row is worded more broadly as "manage payables," payables being the money a company owes.

A further capability concerns people rather than spending records. Through the connector, a user can ask Claude to find team members and to see pending approvals, that is, approvals still waiting for a decision. The tool list includes `get_user_details` and `approve_task`. All of these requests become available once the connector is connected.